**Why would something called an *organization* webhook care about workspaces at all? A colleague says we need a default one.**

Your colleague is right. Although these endpoints receive events about the whole organization, Anthropic stores them in the organization's default workspace. When there is no default workspace, a request to `/v1/organizations/webhooks` returns a `400`.

The storage location has a second effect in this Claude API beta: if the default workspace uses a customer-managed encryption key, Anthropic encrypts an endpoint's `name`, `description`, and signing secret with that key. The default workspace also matters for credentials, because an `org:admin` access token scoped to any other workspace can't make organization webhooks requests.